Priya runs a two-person company that makes scheduling software for physical therapy clinics, and in mid-October 2026 a friend told her Anthropic had just opened up its program for founders. She wanted to know whether she could still get in.

The program is Claude Startups, Anthropic's program for founders building companies on Claude. Anthropic announced its expansion on October 6, 2026. One week later, on October 13, 2026, Anthropic added an update to that announcement: the current cohort was full, and new applications were not being accepted at that time. For Priya, that meant the window announced on October 6 had closed by October 13. Anthropic pointed founders to the Claude Startups page for more details and answers to common questions.